**`role_arn` and `role_session_name`**

`role_arn` and `role_session_name` are string fields on the Compliance API activity `ccr_agent_proxy_anthropic_oidc_token_exchanged`, which records the Claude Code agent proxy trading an identity token for short-lived cloud credentials. Both apply to the "aws" target and are empty for any other. `role_arn` is the IAM role the token was exchanged for, e.g. "arn:aws:iam::123456789012:role/example-role". `role_session_name` is the role session name the temporary credentials were issued under, and it matches the session name recorded in the organization's own AWS CloudTrail log.